An unset `allowedEgressHosts` turns on Claude Code's sandbox in Code sessions when Claude Desktop on third-party (3P) receives its configuration through the Enterprise Admin Console, a bootstrap server, or a managed source such as an MDM profile. Where the sandbox runs, shell commands inside it reach no host. The **Local sandbox** and **Strict sandbox mode** toggles under **Settings > Code** are on and locked. Adding a host to this egress allowlist in the configuration lets shell commands reach that host.